Listing spend limits from Go became possible with Anthropic Go SDK release 1.78.0 on 2026-09-30, which added the list spend limits endpoint. The release before it, 1.77.0, carried the same date and had brought spend limits to the Admin API, along with RBAC groups and roles, Claude Enterprise analytics, usage and cost reports per user, Plugins and Plugin Marketplaces. In 1.77.0, a plugin's org-wide installation setting also became removable, and the Organization API endpoints went GA.